Traffic to Claude Platform on AWS, Anthropic's own service delivered through AWS infrastructure, goes to a hostname that includes the AWS region, and requests are SigV4-signed. The URL takes the form `https://aws-external-anthropic.{region}.api.aws/v1/...`, with the configured region filled in. A SigV4 signature is made for a named service, and the name that applies here is `aws-external-anthropic`.